A whole-application user profile is the one user profile that covers an entire application for Enterprise Frontier Safeguards (EFS) on Claude Platform. You qualify for it by answering No to the question about your end users while holding the key and bucket. The profile comes with a usage restriction tied to that second condition: use it only with the key and bucket that you hold.